**Q: I listed `"hooks/register.js"` in my Claude Code mod's `hooks/hooks.json`, since that's the path from the plugin root. Is that right? And can I list a second module?**

Neither works that way. The path is relative to `hooks.json` itself, not to the plugin root, and `modules` is an array with one path: the path to the hooks module, your mod's entry point. When the module sits beside `hooks.json` in the `hooks` directory, the file looks like this:

```json
{
  "modules": ["./register.js"]
}
```

The same `hooks/hooks.json` file can also hold settings hooks under a `hooks` key, so a plugin can keep its `modules` entry and its settings hooks in one file.